**Q: Model strings for the 5.6 Claude models on the Claude Platform? And did token pricing move?**

The model IDs, the strings that identify each model on the Claude Platform, are these:

```
claude-opus-5-6
claude-sonnet-5-6
```

The first selects Claude Opus 5.6 and the second selects Claude Sonnet 5.6. Both write the version number with a hyphen, `5-6`, and not with a period. On pricing, Anthropic's announcement says that the two models come at the same input and output token prices as the 5.5 models, which are Claude Opus 5.5 and Claude Sonnet 5.5. That statement covers input tokens and output tokens.